**The `skill_id` path parameter of Create Skill Version**

`skill_id` is the path parameter in the Claude API route `POST /v1/skills/{skill_id}/versions`, the Create Skill Version endpoint. It is a string that uniquely identifies the skill getting the new version, for example `skill_01JAbcdefghijklmnopqrstuvw`. The format and length of skill IDs may change over time, so that example shows one ID and not a fixed pattern.